**Q: Our helpers are annotated with `LegacyAPIResponse`, imported from `anthropic._legacy_response`. What should those hints say once we're on `anthropic` 1.x for Python?**

Replace each import and annotation of `anthropic._legacy_response.LegacyAPIResponse` with one of two top-level names. Use `anthropic.APIResponse` where the value comes from `.with_raw_response` on a sync client, and `anthropic.AsyncAPIResponse` where it comes from an async client such as `AsyncAnthropic`.

```python
import anthropic

def body_sync(r: anthropic.APIResponse):
    return r.text()

async def body_async(r: anthropic.AsyncAPIResponse):
    return await r.text()
```

In 0.x a single class covered both clients, so a blanket rename won't do. Check which client feeds each annotated parameter or return value before picking the replacement.